Before a meeting with a business owner, Priya wants to know when her client's private fund will next ask for cash. The platform that tracks the fund doesn't supply those dates, and she is tempted to estimate them from what the client still owes. These requests for cash are capital calls, and the `/pre-meeting` skill in Anthropic's Claude for Financial Advisors plugin has a rule for them. When the read of an alternative investments platform marks capital calls as not available, the held-away alts line in the prep doc says that the platform doesn't give them, using the platform's own words where the read quoted any. The skill forbids two substitutes: a schedule worked out from an unfunded commitment, and a "none" that the platform didn't say.